# Decision guide: redistributing `src/internal/qs` from anthropic-sdk-typescript

This guide covers the query string code under `src/internal/qs` in the anthropics/anthropic-sdk-typescript repository on GitHub. That code is a vendored (copied-in) version of neoqs, which rewrites the qs library in TypeScript. The terms come from the directory's `LICENSE.md`, a BSD 3-Clause License with a 2014 copyright held by Nathan LaFreniere and other contributors.

**Are you passing on the source code?** You may do so, and the redistribution has to keep three things: the copyright notice, the list of conditions and the disclaimer.

**Are you shipping it in binary form?** That is also allowed. Reproduce the notice, the conditions and the disclaimer in the documentation and/or other materials that you provide with the distribution.

**Have you changed the code?** The permission applies "with or without modification", so the same conditions govern an altered copy and an unaltered one.

**Do you want to name the authors when promoting a derived product?** Using the name of the copyright holder or of the contributors to endorse or promote it requires specific prior written permission.

**Are you counting on a warranty?** The licence gives none. The software comes "AS IS", and express and implied warranties alike are disclaimed, with merchantability and fitness for a particular purpose named as examples.

**What if use of the code causes a loss?** The licence states that the copyright holder and contributors are in no event liable for damages arising from use of the software, whether direct, indirect, incidental, special, exemplary or consequential. Its examples include procurement of substitute goods or services, loss of use, data or profits, and business interruption. The exclusion covers any theory of liability, whether contract, strict liability or tort (including negligence), and applies even if they were advised that such damage was possible.